Changes that an agent makes to its memory directory outlast the Claude Managed Agents session. New files, edits and deletions are saved back to the memory store (public beta), and they are recorded as memory versions, the same immutable snapshots that a host-side `memories.update` call generates. On a self-hosted sandbox the change reaches other sessions only once a sync has run. The permission that makes such changes possible is `"read_write"`, the value that `access` takes when the attachment leaves it unset.